Update call queue details is a Zoom Phone endpoint for which the Zoom plugin's granular OAuth scopes reference lists a single scope, `phone:update:call_queue:admin`, with no `:master` counterpart. Three related endpoints have both suffixes: Create a call queue uses `phone:write:call_queue`, Get call queue details uses `phone:read:call_queue` and Delete a call queue uses `phone:delete:call_queue`, each ending in `:admin` or `:master`. The Zoom plugin is a partner-built Claude plugin in the anthropics/knowledge-work-plugins repository.